"Building AI agents for financial services," an article Anthropic published on October 30, 2025, observes that one transaction might set off compliance requirements from several regulators at once. It names the SEC, the FDIC, state banking authorities and, for cross-border payments, international bodies. The article concludes that an AI agent in finance needs to understand more than which actions to take. The agent also has to understand which regulatory frameworks govern each decision and how to document its actions for different audit requirements.